**Why no MCP controls appear in Claude for Desktop**

Claude for Desktop hides its Model Context Protocol (MCP) UI elements until it has at least one correctly configured server, so an app with no valid server entry shows none of them. Servers are listed in `claude_desktop_config.json`, each as a named entry inside the top-level `mcpServers` object. A macOS or Linux entry for a Python weather server run with `uv` looks like this:

```json
{"mcpServers": {"weather": {"command": "uv", "args": ["--directory", "/ABSOLUTE/PATH/TO/PARENT/FOLDER/weather", "run", "weather.py"]}}}
```